SPM, CM, VRM, and CTI are the abbreviations for Bitsight's Security Posture Management, Continuous Monitoring, Vendor Risk Management, and Bitsight Threat Intelligence. An organization using these can ask Claude about its Bitsight data in plain language, because all four are named in the Claude marketplace listing as products that work with the Bitsight MCP server.